Before connecting a brewery's inventory assistant to the Claude API, its developer planned to rename the company's token issuer, `https://login.brewery.internal:8200`, assuming that Anthropic accepts only public addresses. The rename can be avoided.

Workload Identity Federation validates `issuer_url`, `jwks.discovery_base` and `jwks.url`: the scheme must be `https`, the port `443`, and the host a public DNS hostname that resolves to public IP addresses, with no IP literals. These rules apply only to URLs that Anthropic connects to.

Anthropic never fetches `issuer_url` in the `explicit_url` and `inline` JSON Web Key Set (JWKS) modes, or in `discovery` mode when `jwks.discovery_base` is set. It only compares the value to the JWT `iss` claim as a string, so an internal hostname or non-standard port is fine. The brewery can keep its issuer and set `jwks.discovery_base`, which must itself meet the URL rules.